# How to add HubSpot to Claude Tag

These steps give Claude Tag a HubSpot credential and save it as a connector. The work starts in HubSpot and finishes in the Claude Tag admin settings.

1. **Create a private app in HubSpot.** Select the read scopes you need. The typical set is:

   ```text
   crm.objects.contacts.read
   crm.objects.companies.read
   crm.objects.deals.read
   ```

   HubSpot's guide to private apps is at https://developers.hubspot.com/docs/apps/legacy-apps/private-apps/overview.

2. **Open the connect form.** Go to **Organization settings > Claude Tag > Claude's connectors**, click **Add**, and select **HubSpot**.

3. **Complete the two fields.**

   | Field | What goes in it |
   | :- | :- |
   | Claude's private app token | The token of the private app from step 1 |
   | Allowed websites | `api.hubapi.com`, which is already preset |

4. **Include the HubSpot plugin.** The form may offer to include this plugin, which comes from Anthropic's plugin marketplace. When the box appears, keep it selected. When it does not, add the plugin yourself on the **Skills and plugins** tab of the Claude Tag admin settings.

5. **Consider reach before saving.** The first credential that you add for a service from the **Claude's connectors** tab goes live in every workspace and channel the moment you save it. If HubSpot data should be reachable in fewer places, look into where the new connector applies now, while it is still unsaved.

6. **Click Connect.** This saves the connector.